The frontmatter of the math-proof plugin's siege skill (the metadata block at the top of its SKILL.md) includes these two lines:

```
disable-model-invocation: true
disallowed-tools: WebSearch, WebFetch, AskUserQuestion
```

Its `allowed-tools` entry lists Read, Write, Edit, Glob, Grep and Agent. Bash is allowed for running the skill's `scripts/ledger.py` script through python3 or python, and for a fixed set of shell commands: mkdir, cp, mv, cat, test, ls, wc, cmp, grep, printf and echo.